In each SDK language, `AnthropicGoogleCloud` is the client that talks to the Anthropic-managed offering of Claude Models on Google Cloud. The client comes with its own credentials and its own settings. Feature coverage on this offering is not complete: some features are unsupported. The credentials, the settings and the unsupported features are described at `https://platform.claude.com/docs/en/build-with-claude/claude-models-on-google-cloud/anthropic-managed.md`.